**Q: DCF from the `creating-financial-models` skill: it comes with an Excel file, right?**

Right. An Excel workbook holding the full model is one of six outputs listed for discounted cash flow (DCF) analysis in `creating-financial-models`, a custom skill in Anthropic's claude-cookbooks repository. The other five are complete financial projections, free cash flow calculations, the terminal value computation, a summary of enterprise value and equity value, and the valuation multiples that the model implies. So the deliverable includes the steps leading to the valuation, such as the projections and cash flows, as well as the summary values and the workbook.